**Clearing chores that never become urgent**

Docs drift from the code, a config key keeps its former name, a dependency lags a version: such tasks can sit on a list for weeks. Describing one in a Slack message to `@Claude` hands it to Claude Tag, which sends it back as a draft GitHub pull request tied to the thread. To let the session verify its own result, state the completion criteria in the task, for example that CI must be green and the pull request must link back to the thread. Those criteria are called a definition of done.